Tomás coordinates shipments for a furniture importer. His desktop usually holds a messaging app, several spreadsheets, and a carrier website that asks for a password, and he is about to demonstrate his booking routine so that Claude can learn it.

He is using the feature for recording a skill, found in Cowork in Claude for Mac on the Pro, Max, Ultra, and Team plans. A recording captures everything on the screen for the length of the session, along with anything he says. Before starting, he should close any files, apps, or conversations that he doesn't want captured. During the recording he should not type passwords or secrets, and he should not display sensitive information or private conversations. For Tomás, that means signing in to the carrier website before the recording begins.